A prospect list is more useful when it leaves out funders who already give to the organization and puts the best match at the top. To get one from Claude, a nonprofit shares who currently funds it, so those names can be skipped, describes the program it is raising money for, and states what kinds of funders or opportunities it is after. The Claude for Nonprofits skill that takes these inputs in Claude Cowork is /funder-and-grant-research.